Attaching a customer-managed key during Enterprise Frontier Safeguards (EFS, beta) setup on Claude Platform is permanent. It can also permanently turn on Access Transparency, which records Anthropic personnel access to the data it covers, and it turns off some features. Of the three steps to weigh when planning (getting access, attaching a key and using customer-owned storage), the key is the single one that a team may skip.